**Building an end-date reminder for Security posture attestations in Python**

Goal: a daily job that lists attestations on the Security posture page whose end date is within two weeks. The Compliance API's Activity Feed will not reliably announce an expiry, because some end dates pass without any activity. The job therefore does its own date arithmetic.

Its input is stored `org_security_control_attestation_updated` activities for one organization. Each has standard fields such as `id`, `created_at` and `actor`, plus the strings `control`, `action`, `status`, `previous_status` and `review_date`.

```python
from datetime import date, datetime, timedelta, timezone

def due_soon(activities, days=14):
    latest = {}
    for a in sorted(activities, key=lambda a: a["created_at"]):
        latest[a["control"]] = a
    limit = datetime.now(timezone.utc).date() + timedelta(days=days)
    for control, a in latest.items():
        end = a.get("review_date")
        if end is None or a.get("action") == "lapsed":
            continue
        if date.fromisoformat(end) <= limit:
            yield control, a.get("status"), end
```

`review_date` is an ISO 8601 date naming a UTC day, so "today" is computed in UTC. `.get()` returns `None` for a missing key and for `null`, which should be treated alike. That one check skips attestations saved without an end date and cleared ones, which lack `status` too. `previous_status`, unused here, is missing on `attested` activities.

Two limits apply. Sorting on `created_at` orders a person's changes by when they happened, but for an automatic change such as `lapsed` the field holds the recording time, which can trail the cause. The history may also have holes: the feed never backfills changes made while the Compliance API was off or before recording began for the organization, and it rarely misses others. Check the list against the Security posture results endpoint for current results, and tolerate a control that the endpoint omits.